Suppose that a Slack workspace stores a model and one of its channels doesn't. A stored-values read of the channel reports `null` as the model's origin, while a read of what applies after inheritance points to the workspace. Had no level set a model, the second read would report `{"type": "default"}`. A value that the channel stores points to the channel in both reads. Every setting except instructions works this way in `sources` (`Sources` in C# and Go), a field always present on channel and workspace objects in the Claude Tag API, a beta for Claude Enterprise organizations.